Not every kind of Claude Code data falls under zero data retention (ZDR), the arrangement that keeps prompts and responses from being stored at rest once a response is returned, apart from legal or misuse-related needs. Productivity data, with usage statistics as one example, can be exempt from it and may be retained. The exemption depends on one setting in Claude Code: it applies when metrics logging is turned on.